**I precomputed a tool's output and figured I'd hand it over as a `user.custom_tool_result` while creating my Claude Managed Agents session. Its type starts with `user.`, so it qualifies, right?**

It doesn't. The prefix isn't the rule. In the Managed Agents beta, the `initial_events` array on CreateSession, which seeds a session with events at creation, accepts exactly `user.message` and `user.define_outcome`. None of the tool-result event kinds are accepted there, and neither is `system.message`. Validation is all-or-nothing, so one such event also stops the valid ones beside it. Precomputed text can travel in a user message instead:

```json
"initial_events": [
  { "type": "user.message", "content": [{ "type": "text", "text": "Lookup result: 42 open tickets. Triage them." }] }
]
```